**Q: Infrastructure tests are optional in the Canopy build plan, aren't they? It's only a demo app.**

They are mandatory. Canopy's specification in Anthropic's archived riv2025-long-horizon-coding-agent-demo repository marks CDK infrastructure tests as REQUIRED and puts them in infrastructure/test/.

Two kinds are called for. A snapshot test checks that `cdk synth` output matches a known-good template. Assertion tests verify specific properties: the DynamoDB key schema and GSIs (global secondary indexes), the Lambda runtime, memory and timeout, the API Gateway CORS configuration, and least-privilege IAM roles. The first command below runs the tests, and the second validates synthesis:

```bash
cd infrastructure && npm test
```

```bash
cd infrastructure && npx cdk synth
```